**Skill uploaded to Claude. Now what?**

Anthropic's Complete Guide to Building Skills for Claude lists five follow-up steps in the "After upload" part of its quick checklist. Test the skill in real conversations. Monitor it for under-triggering, where it fails to activate when it should, and for over-triggering, where it activates when it shouldn't. Collect feedback from the people who use it. Iterate on both the description and the instructions. And update the version in the skill's metadata, the optional block of custom fields in the YAML frontmatter, where the guide's example records it as `version: 1.0.0`.